**Comparison: Newfront and Hebbia as Claude case studies**

Anthropic's guide to Claude for the financial industry lists two customer case studies, one on Newfront and one on Hebbia. The descriptions and figures below come from Anthropic's summaries of those studies.

| | Newfront | Hebbia |
|---|---|---|
| Type of company | A modern insurance brokerage | An AI platform for knowledge work |
| Relationship to Claude | Uses Claude | Built on Claude |
| Reported benefit | Automates tedious insurance tasks and provides instant support | Helps knowledge workers save thousands of hours |
| Who is served | A 20% market share of US unicorn startups | Over a third of the top 50 asset managers, along with Tier 1 investment banks and law firms |

The two companies stand in different positions. Newfront is a brokerage that applies Claude to its insurance work and to support for the startups it serves. Hebbia is a platform built on Claude, and its customers are other professional firms.

Their headline numbers also count different things. Newfront's 20% is a market share among unicorn startups in the United States, while Hebbia's "over a third" refers to the top 50 asset managers.

Alongside these customer examples, the guide makes a general statement about regulated firms. Anthropic says that the whole Claude ecosystem for financial services runs on the enterprise controls such firms require. The controls it names include ISO/IEC 42001:2023 certification, custom data retention, audit logs, SSO (single sign-on) and SCIM (System for Cross-domain Identity Management).